Every call to Claude in Lena's logistics app goes through a hand-written wrapper function, because she wants the same bit of her own code to run around each request. The wrapper has been copied into several services, and the copies have drifted apart.

Lena uses the AWS SDK package from Anthropic's TypeScript SDK repository (anthropic-sdk-typescript), pinned at 0.3.0. The feature worth examining is middleware, the general term for code that plugs into a client's request handling. Version 0.4.0, released on 2026-06-05, added client support for middleware.

Her first step is upgrading the package to 0.4.0 or later. That same 0.4.0 release also marked Claude Opus 4.1 as deprecated, which she should note if her services use that model.